**What `claude plugin validate` doesn't guarantee**

`claude plugin validate <path>` reports errors and warnings in a Claude Code marketplace file, such as bad names, duplicate entries and malformed sources. A passing result doesn't prove that the plugins will work. Errors can still surface later, at the moment a plugin is installed or loaded. One example is a failure to fetch the plugin's `source`, the location its `marketplace.json` entry tells Claude Code to get it from.